# Worked Example: Answering Four Questions from One Model Record

A developer calls `GET /v1/models/{model_id}`, the Get a Model endpoint of the Claude Models API, which retrieves a single model. This exercise uses part of the endpoint's example response, whose `id` is `claude-opus-5-5`:

```json
{
  "capabilities": {
    "context_management": {
      "clear_thinking_20251015": {"supported": true},
      "clear_tool_uses_20250919": {"supported": true},
      "compact_20260112": {"supported": true},
      "supported": true
    },
    "effort": {
      "high": {"supported": true},
      "low": {"supported": true},
      "max": {"supported": true},
      "medium": {"supported": true},
      "supported": true,
      "xhigh": {"supported": true}
    },
    "server_tools": {
      "code_execution": {"supported": true},
      "supported": true,
      "web_search": {"supported": true}
    },
    "thinking": {
      "supported": true,
      "types": {
        "adaptive": {"supported": true},
        "between_tools": {"supported": true},
        "disabled": {"supported": true},
        "enabled": {"supported": true}
      }
    }
  }
}
```

**Where is the flag for the `xhigh` effort level?** It is at `capabilities.effort.xhigh.supported`. The other four levels, `low`, `medium`, `high` and `max`, follow the same pattern, and `capabilities.effort.supported` is the overall flag.

**Where is web search reported?** The path is `capabilities.server_tools.web_search.supported`. Its sibling entry is `code_execution`, and the group as a whole is flagged at `capabilities.server_tools.supported`.

**Which context management entries are listed?** There are three: `clear_thinking_20251015`, `clear_tool_uses_20250919` and `compact_20260112`. Each is flagged individually, in addition to the `supported` flag on `context_management` itself.

**How is the `between_tools` thinking type checked?** Read `capabilities.thinking.types.between_tools.supported`. Thinking differs from the other three groups because its entries are nested in a `types` object, which also holds `adaptive`, `disabled` and `enabled`. The overall flag stays one level up, at `capabilities.thinking.supported`.

Every flag in this example is `true`. For any model you plan to use, request its own record and read the same paths.